**Where did my own plugin go?**

Kwame, a paralegal, had uploaded a plugin of his own to Claude Desktop. After the firm rolled out a new third-party (3P) configuration, his old chats came back but the plugin didn't. A friend at another firm kept hers through a similar change.

Both relied on the automatic copy of earlier third-party sessions, which brings work stored on the computer under a previous third-party configuration. In Claude Desktop 5.11492.0 or later, the copy includes plugins that you uploaded, and each one stays on or off as you left it.

The exception is an administrator's choice. If the administrator has turned off plugin uploads with the `userPluginUploadsEnabled` setting, the copy leaves uploaded plugins out. Kwame's next step is to ask his administrator whether plugin uploads are turned off in the new configuration.